A meal-planning subscription service is writing its cancellation job. The draft removes the subscriber's record on Claude Platform first, and only later updates the background worker that still tags Claude API requests with that subscriber's identifier.

The steps belong in the opposite order. The record is a user profile, the object created for each end customer and identified by a `uprof_` ID. When an end customer leaves, Claude Platform's sequence is:

1. Stop sending the user profile's ID on that customer's requests.
2. Delete the profile with `DELETE /v1/user_profiles/{id}`.

Testing might hide the mistake in the draft, since inference requests carrying a deleted ID can still succeed for up to about 10 minutes. Past that window, the platforms that check the ID on every request reject them with a `400`. Updating the worker first means no request goes out with a deleted ID.